**Safety assessment committee: what it evaluates**

The safety assessment committee, a sponsor-chosen group that reviews safety information across a development program, should oversee the evolving safety profile of the investigational drug. According to the FDA Draft Guidance for Industry "Safety Assessment for IND Safety Reporting," it does so by evaluating, at appropriate intervals, the cumulative serious adverse events from all of the program's trials. It should also weigh other available important safety information, for example findings from epidemiological studies and from animal or in vitro testing. The protocol template in the clinical-trial-protocol skill of Anthropic's anthropics/healthcare repository quotes this guidance.